Five core classes divide the basic work in the Zoom Video SDK for Windows, according to the partner-built Zoom plugin's API reference in anthropics/knowledge-work-plugins. User management belongs to `IZoomVideoSDKUserHelper`, and a user is represented by `IZoomVideoSDKUser`. Callbacks for session events come through `IZoomVideoSDKDelegate`, while information about the session is read from `IZoomVideoSDKSession`. Session creation, callbacks and features sit on one main singleton object, `IZoomVideoSDK`.